**Comparison: the NCR and its register row in claude-for-manufacturing**

Anthropic's claude-for-manufacturing plugin (in the claude-plugins-official GitHub repository) describes a nonconformance in two separate contracts. Keeping them apart lets the NCR (nonconformance report) contract remain stable.

| | NCR (`ncr.md`) | Quality register record |
|---|---|---|
| Role | The handoff between two skills | The register's row |
| Emitted by | `ncr-writeup` | `ncr-writeup` and `root-cause-capa` |
| Consumed by | `root-cause-capa` | The Quality Register dashboard |

The row takes only the few NCR fields that the register shows, then adds register-only fields. Among the values that come from the NCR:

- `approval_state` is copied at the time of writing and is `draft`, `approved` or `rejected`.
- `customers` lists the affected customers from containment. When no parts reached a customer, it is an empty list.
- `recurrence` is the NCR's value, unchanged.
- `prior_ncr_refs` is drawn from the NCR's `related_records`.

A related field, `previous_fix_held`, is a boolean or null. It is null when no prior record exists or when there is no searchable history, and that null is never read as true.

What the row leaves out matters as much as what it copies. The contract's rule is "References, never documents." A row holds the NCR reference and a one-line summary of the condition found. It never holds the NCR itself, the 8D investigation report, or anything from a redacted customer pack. Customer names and notification deadlines do appear in it, and for that reason the register is internal.